**Q: Requirements for Token Weather? Version, env vars, anything else.**

The Token Weather mod needs Claude Code 2.1.287 or later, where mods load by default. It also needs a terminal, because `AbovePrompt`, the component for the band above the prompt, is drawn on the terminal surface only. There are no environment variables or configuration to set. Two earlier version numbers appear in the mod's history: it was built and tested on Claude Code 2.1.280, and `claude plugin validate` passes on 2.1.285. The stated requirement for running it remains 2.1.287 or later.